# Migration guide: keeping traces connected when C# code moves from raw HTTP to the Anthropic SDK

Suppose a service has been calling the Claude API with hand-built HTTP requests and is switching to the Anthropic C# SDK. Its OpenTelemetry traces should still show the Claude API's spans beneath the service's own work. A span is the record of one operation, and trace context is the data that ties a span to its trace.

## Before: manual injection

Without the SDK, the service passes the trace context itself by adding it to the headers of each `request`:

```csharp
using System.Diagnostics;                  // Activity
using OpenTelemetry;
using OpenTelemetry.Context.Propagation;   // TraceContextPropagator, PropagationContext

new TraceContextPropagator().Inject(
    new PropagationContext(Activity.Current?.Context ?? default, Baggage.Current),
    request,
    (carrier, key, value) => carrier.Headers.Add(key, value));
```

Any code path that stays on raw HTTP, or on a client other than the SDK, keeps this step.

## After: nesting

With the SDK, the connection comes from where the call is made. Start one of your own spans and call the SDK while it is open. The result has three levels: your span is outermost, the SDK span is inside it, and the API span is inside the SDK span.

```csharp
var source = new ActivitySource("MyService");

using (source.StartActivity("summarize_issues"))
{
    // parameters holds a user.message event.
    await client.Beta.Sessions.Events.Send(session.ID, parameters);
}
```

The call shown uses the beta Sessions API. The tracer provider, which collects spans from named sources, needs `AddSource` for both `"MyService"` and `com.anthropic.sdk.csharp*`.

## Imports after the move

| Namespace | Used for |
|---|---|
| `Anthropic` | the SDK client |
| `Anthropic.Core` | `OpenTelemetryContentMode` |
| `System.Diagnostics` | `ActivitySource`, `Activity` |
| `OpenTelemetry`, `OpenTelemetry.Trace` | tracer provider setup |
| `OpenTelemetry.Context.Propagation` | header injection on remaining non-SDK paths |